**Q: Forty client channels in Slack, each needing its own instructions for Claude, and I'm the one clicking through them all. Please tell me this can be automated.**

It can, provided you're a Claude Enterprise organization. Claude Tag is the product where Claude answers in a Slack thread when mentioned, and the Claude Tag API lets your own systems manage it. Through the API you change and audit Claude Tag's settings for channels and workspaces, and you control what Claude can access in them. A script can give every client channel its particular instructions, so no person has to configure them one by one. Two limits apply: the API is still in beta, and only Claude Enterprise organizations can use it.